**Q: How can I tell whether we're actually enabled for MCP tunnels? I'm new here and inherited a research preview tunnel from a colleague.**

Open that tunnel's page in claude.ai under **Organization settings > Tunnels** and look for one of two markers: a **Beta** badge or a **Beta token**. Either one on a research preview tunnel means that your Claude Enterprise organization has access to MCP tunnels.

Seeing neither means you need to ask your Anthropic account team for access, then check the page again. Your colleague's participation in the preview doesn't settle the question, because research preview access isn't carried forward. The inherited tunnel keeps working in the meantime, so a tunnel that still serves traffic is no proof that access was granted.